**Inline-JWKS federation issuers: one per cluster**

An inline-JWKS federation issuer is a Workload Identity Federation issuer for the Claude API whose token validation keys are pasted into its configuration. It should cover a single Kubernetes cluster. Where several clusters share an issuer URL, register each cluster's JWKS as its own federation issuer, and bind each federation rule to that issuer only through `issuer_id`.

```json
{
  "name": "onprem-k8s",
  "issuer_url": "https://kubernetes.default.svc.cluster.local",
  "jwks": {
    "type": "inline",
    "keys": [{ "kty": "RSA", "kid": "...", "n": "...", "e": "AQAB" }]
  }
}
```